**Export in Claude Desktop's configuration window (Claude for Government)**

Export, in the Configure Third-Party Inference window of Claude Desktop, produces configuration files for an agency's device management system. It is used after a Claude for Government pilot on one machine, when the bootstrap address has been entered and sign-in is done. The administrator reopens the same configuration window, which is available from the Developer menu, and runs Export to prepare for the fleet.